`chatAdvancedFileAnalysisEnabled` was a Claude Desktop managed setting. Release v19.56994.1 (2026-12-22) removed it and marked the removal as a breaking change, with `desktopHome` named as the setting to use instead. The old key had already stopped having an effect on many installations: versions from 4.16336.0 on had ignored it since December 17, 2026.